# The three Entra ID sign-in flows compared: Claude Desktop on 3P with Microsoft Foundry

The key `inferenceFoundryAuthFlow` selects how a user signs in to Entra ID inside Claude Desktop. The flows differ in how long an attempt may last, who keeps the credential and what ends silent renewal.

| | `device-code` | `browser` | `broker` |
| - | - | - | - |
| Time limit per attempt | Five minutes | Ten minutes | Five minutes |
| Credential holder | The app | The app | The operating system's broker |
| What the app stores | Encrypted refresh token | Encrypted refresh token | A reference to the signed-in account |
| **Sign in again** appears when | The refresh token expires or is revoked | The refresh token expires or is revoked | The broker can't renew the token silently |

The refresh token is encrypted with Keychain on macOS and DPAPI on Windows. The first two columns match on storage because those flows save one token against one app registration. As a result, switching between `device-code` and `browser` does not by itself trigger a new sign-in.

Two buttons restart sign-in, each in its own situation. **Sign in with Microsoft** starts over after an attempt failed because the user did not finish within the time limit. **Sign in again** appears later, for a user who was signed in and whose credential cannot be renewed silently, and it reopens the configured flow.

The broker flow relies on Web Account Manager on Windows or Company Portal on macOS and does not work on Linux. For a device that cannot meet the broker requirements, set `inferenceFoundryAuthFlow` to `browser` on that device.